A Mission Control Dashboard is the early win that Jon Blackwell, HubSpot's Manager of Business Systems, recommends for teams adopting Claude Cowork. Once connections such as Google Drive, Asana, Slack and calendar are configured, Claude can pull context from all of them into one place. Blackwell described it in Anthropic's Q&A as low-effort and high-visibility, and said it "tends to be the moment teams go from curious to convinced."